A legal-research assistant keeps its model name in a configuration file. To prepare for Google Cloud, a teammate added a helper that takes that name, sticks a provider label on the front, and appends an `@` sign followed by a date.

The helper should be deleted if the target is Claude Models on Google Cloud (Anthropic managed), the Anthropic-operated Claude API accessed through a Google Cloud project. That platform takes the Claude API's own model IDs unchanged. An ID carries no prefix, and it has no `@` date separator. The configuration holds plain values like these:

```text
claude-opus-5-6
claude-sonnet-5-6
```

One configuration value therefore serves both the direct Claude API and the Anthropic-managed Google Cloud offering. The rule covers the Anthropic-managed platform only. Vertex AI, which Google operates, is a separate service with a request format of its own.